**`include_archived` on `anthropic_beta_tunnels`**

`include_archived` is an optional Boolean argument of the `anthropic_beta_tunnels` data source, which lists tunnels in the public beta Anthropic Terraform provider (`anthropics/anthropic`). It controls whether archived tunnels appear in the results. The default is false, so a block that omits the argument returns an `items` list without archived tunnels. Setting it to true brings them into the list.

```hcl
data "anthropic_beta_tunnels" "with_archived" {
  include_archived = true
}
```